A game studio's tools engineer fixed a problem in the team's level-design plugin and wants a build job to make the corrected files appear in claude.ai right away. The plugin belongs to a marketplace synchronized from a Git repository, and the engineer has been searching the Plugins API on Claude Platform for a call that triggers a refresh.

That call does not exist. For a plugin in a marketplace synchronized from Git, the way to store a new version is to change the files in the repository. The next synchronization then stores the new version. The Plugins API cannot start a synchronization, but someone who manages the marketplace can start one in claude.ai. The build job's part is therefore to get the change into the repository. When the fix is urgent, the engineer asks a marketplace manager to start the synchronization.